Claude for Foundation Models (`ClaudeForFoundationModels`) is not a general-purpose client for Anthropic's Messages API. This beta Swift package exposes Claude only as a provider for Apple's Foundation Models framework, along with the types that configure that provider. An app drives Claude through `LanguageModelSession`, the same API used for Apple's on-device model, on iOS 27, macOS 27, visionOS 27 or watchOS 27 (beta).